**Q: We send Claude Desktop telemetry to an observability vendor's hosted collector. Reusing each user's inference login for auth looks like the easiest route. Is that a good idea?**

Not for a collector that someone else runs. Claude Desktop on 3P (the third-party deployment) has an `otlpAuthMode` key, labeled "Collector authentication" and available since 1.30096.1, that accepts `none` or `inference-credential`. Choosing `inference-credential` sends the user's bearer-token inference credential to the OpenTelemetry collector. That same credential can also make model requests as the user, so use this mode only for a collector that you operate.

For your vendor's collector, set `otlpHeadersHelper` instead. It names a script that prints collector headers as JSON, and you should have it supply a credential that can only send telemetry.